**I have an Admin API key, so I assumed it covers everything organization-level in the Anthropic Terraform provider. Is that true?**

It covers only part. Among the main organization types in the beta `anthropics/anthropic` provider, an Admin API key handles workspaces, workspace members and external keys: `anthropic_workspace`, `anthropic_workspace_member` and `anthropic_external_key`.

It doesn't cover the service account types (`anthropic_service_account`, `anthropic_workspace_service_account`) or the federation types (`anthropic_federation_issuer`, `anthropic_federation_rule`, `anthropic_federation_rule_workspace`). For those, use a Claude API credential with the `org:admin` scope. At a terminal, that is an `ant auth login` with `--scope org:admin` by an organization admin. In a pipeline, it is a federation rule with `org:admin`, created in the Claude Console and targeting a service account whose `organization_role` is `admin`.